**HIPAA readiness and the enrollments endpoint**

HIPAA readiness, when enabled for an organization, makes the Admin API's `GET /v1/organizations/academy/enrollments` unavailable to that organization. Requests for Claude Academy enrollments then return 404, and there is no solution for this case. An identical 404 is returned when the key belongs to a parent organization, so the response doesn't reveal which of the two applies. Check both causes whenever this endpoint answers 404.